**Claude Science After the Standalone App**

Claude Science began as a standalone desktop app and now lives inside Claude, at claude.ai/science. Access to the standalone app ended on December 16, 2026, and on January 8, 2027 for Enterprise. Those dates hold for everyone, including people for whom Claude Science in Claude isn't available yet.

The product itself continues. Once a user turns on Claude Science (beta) in Claude, the familiar research tasks remain possible: analyzing data, connecting to remote compute, searching scientific databases, reviewing the literature, and creating reproducible figures. Members of Team and Enterprise organizations may have to wait for an admin to turn on or allow Claude Science first.

Understanding where the old work lives explains most of the transition. The standalone app saved projects, chats, and files on the computer or server where it ran, not in the user's Claude account. Three things follow:

- The work was not deleted when access ended.
- The work does not appear in Claude automatically, and the user has to add it.
- The work can't be opened in the app once access has ended.

Because that machine may hold the only copy, a user should not erase it, and should not delete the `.claude-science` folder or any other data location they chose for the app.

The standalone app can no longer be downloaded, whether to reinstall it or to set it up on a different computer. This doesn't block the move, since adding app work to Claude at claude.ai/move-claude-science requires neither the app nor access to it.